**I put a `clear_at` system message inside my few-shot examples, and it seems never to reach the model. What's happening?**

A turn-scoped system message (`clear_at: "next_user_message"`, beta header `mid-conversation-system-clear-at-2026-08-21` on the Claude Messages API) renders only while no user message follows it. In history you author, such as few-shot examples or a transcript imported from another system, one that already has an assistant turn and a user message after it never renders at all.

If the model should read the text, leave `clear_at` unset, and it renders on every request. If it shouldn't, omit the message.

That choice exists only for history you write. When you resend a conversation containing thinking blocks that Claude returned, every message must stay exactly as sent, including its `clear_at` value.